**I'm new to tool use. Can you walk me through what happens, step by step, when Claude has the zoom tool from the Claude Cookbook?**

The Python notebook "Giving Claude a zoom tool for reading fine image detail" runs a loop with `claude-fable-5`. First, you send one user message that carries both the question and the image. Claude sees that image in 28-by-28-pixel patches. When a detail is too small to read, Claude calls `zoom(x1, y1, x2, y2)` with pixel coordinates. Your `handle_zoom()` function then crops that region from the full-resolution original and returns it magnified. Claude may zoom again after seeing the crop, and this exchange of zoom call and magnified crop repeats until Claude gives its answer.